**`MessageRenderer` and actions**

`MessageRenderer` (`client/components/MessageRenderer.tsx`) displays a chat message in the Actions Specification (v2) of the Claude Agent SDK email-agent demo. Below the message content it renders one `ActionButton` for each agent-created action in `message.actions`, keyed by `instanceId`. It does so only when the array exists and has at least one entry. Clicking a button sends an `execute_action` message with `sendMessage` from `useWebSocket()`.

```typescript
const { sendMessage } = useWebSocket();

const handleActionExecute = (instanceId: string) => {
  sendMessage({
    type: "execute_action",
    instanceId,
    sessionId: message.sessionId
  });
};
```